TLS-intercepting forward proxies need three common settings for a Claude Enterprise MCP tunnel, whether you exempt the tunnel client or inspect all connections. First, the `anthropic-beta` header must pass unchanged in the setup component's requests to `api.anthropic.com`. Second, the `Authorization` header must stay out of the forward proxy's logs. Third, if you use Tenant Restrictions, a network-level access control, keep `api.anthropic.com` under interception and include the organization that owns the tunnel in the Tenant Restrictions list.